**Q: A colleague mentioned a Claude plugin called Revalidata Contracts. What is it, and where do I find it?**

Revalidata Contracts is listed in the Claude plugin marketplace at claude.com/marketplace/plugins/prism-mcp, under the subtitle "Revalidata – Contract Deadline Reader". Its listing sums up the purpose in one line: "Give your AI agent a contract reader." The plugin reads contracts such as leases, mortgages and insurance policies and lists the deadlines and critical dates it finds in them, although the listing cautions that it can miss dates. Note that the page address ends in prism-mcp, not in the product's name, and the plugin's tool names begin with `prism_` as well. The marketplace page has an "Add to Claude" link.